**I need to trace a click through the server. What is the order of operations on the backend of the email-agent demo?**

The component to follow is `ActionsManager`, which executes actions, the demo's one-click operations. The v2 Actions specification of the email-agent demo (claude-agent-sdk-demos repository) gives it seven steps:

1. Look up the action instance.
2. Load the template by `templateId`.
3. Create an `ActionContext` with full capabilities. This object gives handlers access to email operations, AI and external APIs.
4. Call the template's `handler(params, context)`.
5. Log the execution to `.logs/actions/`.
6. Return the result to the client.
7. Inject a result message into the chat session.

Logging comes after the handler call and before the result goes back to the client.